Generating the JWT server-side, checking its expiration (typically 24 hours), confirming the topic equals the token's `tpc` value and confirming the SDK key are the four steps the Zoom plugin's guide gives for one kind of failed join. They address an expired token (look at the `exp` claim), a malformed token, an incorrect SDK key or secret, or a topic mismatch. In the Zoom Video SDK for web, any of these can make `join()` fail with "Invalid signature".